A marketing-copy platform calls Claude through both the US multi-region and EU multi-region endpoints on Google Cloud. Its architect has sketched a single bucket for all retained prompts and responses, placed near the team's other storage.

Enterprise Frontier Safeguards (EFS) on Claude models on Google Cloud (Google managed), in beta (Preview), needs a different design. In EFS, a region is a group of endpoints, and each region in use needs its own bucket in a fixed location:

| Region | Endpoints covered | Bucket location |
| --- | --- | --- |
| `us` | US multi-region | `us-west3` |
| `eu` | EU multi-region | `europe-west4` |
| `global` | Global | `us-east4` |

The architect therefore plans two buckets, one in `us-west3` and one in `europe-west4`. Using the Global endpoint as well would require a third, in `us-east4`.